Writing expected results for a regression suite, a developer of a ski-resort concierge needs two cases. Chats begin on Claude Sonnet 5.5 or Claude Haiku 5.5 and escalate to Claude Opus 5.5, once with the history intact and once with the guest's first message rewritten.

An observation of preserved thinking from 2026-10-14 covers both. A `thinking` block from Claude Sonnet 5.5 or Claude Haiku 5.5 was replayed to Claude Opus 5.5. On an unchanged history the result was `[]`, an empty list: the block was accepted. After an edit to the first user message, the block was dropped as `prefix_binding_mismatch`, the report for a conversation that differs from the one the block was produced under.

The escalation alone cost nothing in that observation, while the edit lost the block. The concierge's code should leave earlier messages untouched when it hands a chat to Claude Opus 5.5.